Two environments, staging and production, run the same Java homework-feedback service for a coding bootcamp. A smoke test reads the API address off the client's backend object to confirm that each deployment points where it should. The developer upgrades the Claude API Java SDK from v2 to the release that uses API version `2026-10-21`, and the compiler rejects the smoke test.

The cause is a removed method: `AnthropicBackend` no longer has `getBaseUrl()`. Calling `baseUrl()` gives back the same value, so the fix is a rename and the test's expected addresses stay as they are.

```java
// Before (v2)
backend.getBaseUrl();

// After
backend.baseUrl();
```

`FoundryBackend` loses `getBaseUrl()` in the same release. On that class, `baseUrl()` returns the URL that requests go to, which ends in `/anthropic`.